Per-member and per-day usage and estimated spend, over ranges no longer than 31 days, became available to Claude for Government tenants in release 2026.12.16.1. Only a single table appeared at once, and the **Group by** control decided which. A choice of organizations waited for a click on **Apply**, and the one-step selection of every organization on a billing account was dropped. These changes all landed on the Analytics page of the tenant portal.